**New to this: if I never set a timeout, how long will my Java call to Claude wait?**

Ten minutes is the default timeout for a non-streaming request in the Anthropic Java SDK. A non-streaming request is one that returns the whole response at once, such as `client.messages().create(params)` returning a `Message`. Timeouts are among the errors that the SDK retries automatically, up to two times by default, so reaching the limit can lead to another attempt. You can replace the 10-minute default for one call with `RequestOptions`, or for every call with `timeout` on the client builder. For longer-running requests, consider streaming.